An office wall-display app called TeamBoard is nearly ready for release. One of its tiles shows yesterday's Claude Code sessions and commits, and the developer notices that his requests say nothing about which app sent them.

Integrations that call the Claude Code Analytics API are encouraged to set a User-Agent header, which helps Anthropic understand usage patterns. The suggested form gives the app's name, its version and a URL, as in `User-Agent: YourApp/1.0.0 (https://example.com)`. It goes alongside the usual version header and the Admin API key:

```bash
curl "https://api.anthropic.com/v1/organizations/usage_report/claude_code?\
starting_at=2025-09-08" \
  -H "anthropic-version: 2026-10-21" \
  -H "x-api-key: $ANTHROPIC_ADMIN_KEY" \
  -H "User-Agent: TeamBoard/1.0.0 (https://example.com)"
```

The header identifies the app and doesn't authenticate it, so Admin API credentials are still required.